Before writing any code, Dmitri, a systems administrator at a Claude Enterprise customer, wants a quick terminal check of whether colleagues have asked for one integration from the connector directory.

A single curl call to the Get Connector Request endpoint of the Claude API answers that:

```bash
curl https://api.anthropic.com/v1/organizations/connector_requests/$DIRECTORY_CONNECTOR_ID \
    -H 'anthropic-version: 2026-10-21' \
    -H 'anthropic-beta: ce-connectors-2026-09-16' \
    -H "Authorization: Bearer $ANTHROPIC_API_KEY"
```

`DIRECTORY_CONNECTOR_ID` holds the connector's directory listing ID, prefixed `mcpd_`. `ANTHROPIC_API_KEY` holds an Admin API key with `read:connectors` or `read:org_audit`, or a Compliance Access Key with `read:compliance_org_data`, accepted only while the Compliance API is enabled. A 200 response returns the Connector Request, which gathers current members' requests for that connector. A `404` comes back if no current member asked for it or if the beta header is missing. The Connectors API is in beta and limited to Claude Enterprise organizations.